**`builtinBrowserDataImportEnabled`, `builtinBrowserSignInCodesEnabled` and `builtinBrowserClientCertificateHosts`**

These three managed-configuration keys apply to the built-in browser of Claude Desktop on 3P, the third-party deployment of the desktop app. `builtinBrowserDataImportEnabled` appears as "Import cookies from other browsers". `builtinBrowserSignInCodesEnabled` appears as "One-time sign-in codes". `builtinBrowserClientCertificateHosts` appears as "Sites allowed a client certificate in the built-in browser and preview panes". They sit in the Capabilities category, and none of them has the badge that marks a key as also working with the Admin Console.